**Google Cloud, Anthropic managed: how do we authenticate to the Compliance API?**

*Everything I've seen passes a key in `x-api-key`, and we have no such key.*

You aren't expected to have one. Organizations on Claude Models on Google Cloud (Anthropic managed) don't create Compliance Access Keys or Admin API keys for the Compliance API. To read the Activity Feed (the organization's activity events) or to call the Safety Cases API, use the platform's credentials and its base URL without the workspace.

The pattern you've seen, a key in `x-api-key` sent to `https://api.anthropic.com`, belongs to organizations that hold one of those two key types. Endpoints still live under `/v1/compliance/*` for your organization, and each request still takes the `anthropic-version` header.